A property-listing site checks its Ruby code with Sorbet. Once it moves to Ruby SDK v2 for Claude API version `2026-10-21`, the type check rejects a Claude Managed Agents (beta) text block built with `type: "text"`, and some signatures name aliases that no longer exist.

Version 2 removed the enum modules of required one-value fields, and their `Type::OrSymbol` and `Type::TaggedSymbol` aliases went with them. The fields are now a `Symbol`. `OrSymbol` also allowed a `String`, which is why the string passed the check before. Either form below resolves it:

```ruby
Anthropic::Beta::Sessions::BetaManagedAgentsTextBlock.new(text: "Hello Claude!")
Anthropic::Beta::Sessions::BetaManagedAgentsTextBlock.new(type: :text, text: "Hello Claude!")
```

Projects that use RBS signatures have a matching edit: the `type_` alias of each such class is gone, and the field's type is the literal, such as `:text`.